**How an MCP client launches a Rust server from crates.io**

Some MCP servers are launched simply by binary name, with the executable already sitting on PATH at `~/.cargo/bin`. That is the runtime model for servers listed in the MCP Registry (in preview) with `"registryType": "cargo"`, the type for Rust crates on crates.io. The binary gets there through one installation, after which no further install step is involved in execution. For a crate whose identifier is `widget-mcp`, the one-time command is:

```bash
cargo install widget-mcp
```